Sprint planning at a fantasy-sports commentary app produced five automation tickets for its Claude Platform on AWS setup: invite new hires, rotate API keys, chart rate limits, create a workspace per league, and report daily spend. The tech lead needs to know which can be scripted.

On Claude Platform on AWS, only four groups of Admin API endpoints work: workspaces, external keys for customer-managed encryption (CMEK), telemetry destinations, and usage and cost analytics (beta). The workspace ticket and the spend ticket fit within those groups.

The other three tickets have no endpoint there. Members, workspace members, invites, API keys and rate-limit reports are all unavailable, as are the legacy usage and cost reports. The calls that do work go through Amazon's gateway, signed with the user's AWS credentials, since Admin API keys and OAuth tokens don't work on this platform.